bunq became the first bank to launch real-time speech-to-speech AI translation in 2024, according to Anthropic's customer story about the European neobank. The feature lets users speak to support agents in their native language while Finn, bunq's AI assistant, translates in real time. The bunq app itself is also translated into 38 languages.